**Post-incident review: advice that ignored the executor's plan**

*Setup.* Our refactoring agent uses the advisor tool on the Claude API (beta, header `advisor-tool-2026-03-01`). The executor, the model doing the work, is `claude-sonnet-5`. The advisor, the stronger model it consults mid-generation, was `claude-opus-5-6`.

*Symptom.* After one advisor call, the executor took a direction unrelated to the plan it had been developing.

*Investigation.*

1. We opened the `server_tool_use` block named `advisor` and saw an empty `input`. This is normal. The executor decides when to call, and the server provides the context, so nothing was dropped there.
2. We tried to read the advice and could not. `claude-opus-5-6` returns encrypted advice, legible to the executor but not to our application. We reran with `claude-opus-4-8` as the advisor, which lets us read the advice.
3. We compared the advice with what the advisor is given: our system prompt, tool definitions, prior turns, tool results, and the executor's text so far in the turn. The plan had never been written as text. It existed only in thinking blocks, which the advisor cannot be counted on to see.

*A theory we discarded.* One engineer expected the advisor to open repository files itself. It cannot. Tool definitions appear in its transcript, but the advisor runs with no tools and no context management. It also operates under a system prompt that Anthropic supplies, and ours reaches it as quoted material in the transcript.

*Action.* We will have the executor state its plan in ordinary text before it consults the advisor, so that the plan becomes part of the transcript.